**When Claude searches my project in the VS Code extension, I believe the files it finds are clickable. True? And what does Open diff show once an edit is done?**

True for the extension's new look, its updated appearance, following Claude Code 2.1.336. That release improved the rows for Grep and Glob, two of Claude Code's search tools: the files they find open as links under the row, and the counts on those rows say what they count.

Open diff was improved in the new look as well. For a finished edit, it shows the change in the diff editor with the whole file, so you can read the edit along with the rest of the file's contents.